To leave approval of GitHub pull requests with people and limit Claude to comments, both rules in a Claude Approvals policy file use `verdict: { claude: comments, seats: 2 }`. Claude's review is still named: `advisory: [claude/code_review]` in the first rule means a pull request can get a Code Review, which is billed. This two-person arrangement is the starter policy titled "Keep two people on each change".

```yaml
# .claude/approvals.yml
version: 1
mode: observe
rules:
  - purpose: "A change takes two people."
    paths: ["**"]
    verdict: { claude: comments, seats: 2 }
    advisory: [claude/code_review]
  - purpose: "A change in a .claude folder takes two people."
    paths: ["**/.claude/**"]
    nested: inherit
    verdict: { claude: comments, seats: 2 }
```